`cache_read_input_tokens` has fallen to zero for an auction-house cataloguing assistant. The `usage` numbers from the Claude API show that the cached prefix broke but not where, and the developer would rather not build request logging to find out.

Two methods locate the break. The first is manual: log the full JSON body of several consecutive requests, strip the `cache_control` markers, and diff adjacent pairs to find the first divergence in the shared part.

The second is cache diagnostics, which makes the comparison server-side and needs no payload logging. It is opt-in and exists only on platforms that offer it. Every request carries a `diagnostics` object whose `previous_message_id` is `null` at first and the previous response's `id` afterwards. On later turns, `diagnostics.cache_miss_reason.type` names where the requests diverged: model, system, tools or message history. On platforms without the feature, the manual diff is the route.